**A memory path showed up with `%2e%2e%2f` in it. What is that, and should I reject it?**

*Found it while fuzzing our Claude memory tool handler. Our filter let it through.*

That string is a URL-encoded traversal sequence, the encoded form of `../`, and your handler should watch for it. Traversal sequences can lead a path out of `/memories`, the directory where the memory tool keeps Claude's files. Safeguards to consider for each path:

- Require that it starts with `/memories`.
- Reject it if it contains `../`, `..\\`, or another traversal pattern.
- Look for URL-encoded sequences such as `%2e%2e%2f`.

Pair these string checks with resolving the path to canonical form and confirming that it stays inside the memory directory. Validation must run on every path in every command.